A new IT lead at a publishing house, Helena, is asked whether employees can put their homemade Claude workflows in front of the entire company. Nobody remembers configuring anything, and a friend at another firm tells her what the default was there. The answer in Claude Enterprise lies in the Publishing setting, which controls whether members can submit a skill (a packaged workflow Claude loads when needed) or a plugin (a bundle of skills and other components) to the organization library, where it can reach the whole organization. It takes three values: "Off", "Requires review", or "Open". When no one in an organization has chosen a value, a default applies, and that default is not the same for every organization. Helena should therefore check her own value in Organization settings instead of relying on her friend's.